In the Model Context Protocol (MCP) specification version 2026-07-28, external authorization via URL mode elicitation is the pattern by which an MCP server obtains a user's permission to access a third-party service. URL mode elicitation is a request in which the server directs the user to an external URL. The pattern opens with two server-side steps. First, the MCP server takes the role of an OAuth client toward the third-party service and generates an authorization URL. Second, it stores internal state that binds the elicitation request to the identity of the user.